**Q: First time comparing our features against competitors. How does the competitive-brief skill say to build the table, and can I group features the way our engineering teams do?**

Group them the way buyers do instead. The competitive-brief skill in Anthropic's product-management plugin builds a feature comparison matrix, a table rating each product on each capability, in three steps.

First, define capability areas. These are functional categories that matter to buyers, and the skill says to use the categories buyers use when evaluating, not your internal architecture. Second, list the specific features or capabilities to compare under each area. Third, rate each competitor, applying a consistent rating scale throughout.